**Files in the Claude apps gateway AWS Terraform module**

The Claude apps gateway AWS Terraform module in anthropics/claude-code is made up of five files:

- `versions.tf` pins the aws and random providers.
- `variables.tf` declares all inputs, with defaults that match those of the AWS example's `setup.sh` script.
- `main.tf` defines the resources.
- `outputs.tf` exposes the ALB DNS name and zone ID, the image, the roles and the DB endpoint.
- `terraform.tfvars.example` is a template that the operator copies to `terraform.tfvars` and then edits.